**Q: Which JupiterOne connector tools handle queries, entity types and alerts?**

Three tools in the JupiterOne connector for Claude cover those jobs. The first, `execute-j1ql-query`, runs J1QL queries, which are the queries the connector runs against your JupiterOne asset inventory. The second, `list-entity-types`, is for exploring entity types. The third, `get-active-alerts`, retrieves active alerts, which fits the connector's stated ability to triage them. All three appear among the tools in the connector's Claude marketplace listing, which describes JupiterOne as an agentic risk management platform that maps cloud resources, identities, devices, vulnerabilities and their relationships into a queryable graph.